**Worked example: clearing, compaction and memory in one Claude API session**

A Claude Cookbook demo published on March 20, 2026 gave a research agent eight documents to read in two batches of four, with three context tools active. Tool-result clearing drops old tool outputs, compaction replaces the conversation with a summary, and the memory tool writes notes to persistent storage. The Python settings, which rely on two betas, were:

```python
betas = ["context-management-2025-06-27", "compact-2026-01-12"]
context_management = {
    "edits": [
        {
            "type": "clear_tool_uses_20250919",
            "trigger": {"type": "input_tokens", "value": 200_000},
            "keep": {"type": "tool_uses", "value": 6},
            "clear_at_least": {"type": "input_tokens", "value": 30_000},
            "exclude_tools": ["memory"],
        },
        {
            "type": "compact_20260112",
            "trigger": {"type": "input_tokens", "value": 180_000},
        },
    ],
}
```

After the first batch, context stood at 167,185 tokens. That was below both triggers, so neither edit ran. The second batch pushed context past about 330K tokens, and on turn 5 clearing removed the earliest file reads. Compaction then condensed what was left into a summary of about 2,839 tokens. Memory followed its own schedule: the agent viewed `/memories` on turn 1 and went on to save three note files there for future sessions.

Recorded context peaked at 169,938 tokens, against 335,279 for an unmanaged baseline run. The session completed in 13 turns with 13,749 tokens in the window.

The 200,000 and 180,000 triggers were chosen to make the rise in context visible in the demo, and they are not a production recommendation. A useful division of labor among the three tools takes tuning, so expect to try several values on your own workload.